**Which interpreter goes into the agent's container image**

When building a container for an agent written with the Claude Agent SDK, the version to install follows from the language. An application in TypeScript calls for Node.js at version 18.14 or later, and an application in Python calls for Python at version 3.10 or later. These minimum versions, Node.js 18.14+ and Python 3.10+, are the language runtime requirements of the TypeScript and Python Agent SDKs.